**Q: The token update wants a "resource ID." I never assigned one! Is it the repo URL, or maybe the mount path? Using Claude Managed Agents in Java.**

Neither. A GitHub repository mounted in a session has a resource ID of its own, and the token update call needs that value. You read it by listing the session's resources through the Anthropic Java SDK's beta API:

```java
var repoResourceId = client.beta().sessions().resources()
    .list(session.id())
    .data()
    .get(0)
    .asGitHubRepository()
    .id();
```

`list(session.id())` fetches the resources, `data()` exposes the entries, `asGitHubRepository()` gives you the entry as a GitHub repository, and `id()` returns its resource ID. Index `0` is correct only when the repository you want is the first listed resource. Pass the result as the first argument of `client.beta().sessions().resources().update(...)`.